# Reference table: omitting or disabling thinking on recent Claude models

Two request choices in the Claude Messages API change meaning from one model to the next: leaving the `thinking` field out, and sending `"thinking": {"type": "disabled"}`. Adaptive thinking is the mode written as `{"type": "adaptive"}`. Effort is the value of `output_config.effort`.

| Model | `thinking` omitted | `{"type": "disabled"}` | Default effort |
| --- | --- | --- | --- |
| Claude Opus 5.6 | Adaptive thinking | 400 at every effort | `medium` |
| Claude Sonnet 5.6 | Adaptive thinking | 400 at every effort | `medium` |
| Claude Opus 5.5 | Adaptive thinking | 400 at every effort | `medium` |
| Claude Opus 5 | Adaptive thinking | Accepted at `high` or lower; 400 at `xhigh` or `max` | `high` |

**Always on versus on by default.** The first three rows describe models where thinking cannot be switched off. Opus 5.6, Sonnet 5.6 and Opus 5.5 also reject a thinking budget with a 400, which leaves `output_config.effort` as the control for how deeply they think. Opus 5 thinks unless told otherwise, and it can be told otherwise only while effort is `high` or lower.

**The earlier baseline.** Claude Opus 4.8 and Claude Opus 4.7 did no thinking when the field was absent. A request body without `thinking` therefore begins running adaptive thinking when its model changes from either of them to Opus 5.

**The shifting effort default.** A body with no `output_config.effort` runs at `high` on Opus 5 and at `medium` on Opus 5.5, Opus 5.6 and Sonnet 5.6. To keep `high` after such a move, state it:

```json
"output_config": {"effort": "high"}
```